Weak or absent assignment language goes at the very top of an IP review memo in anthropics/claude-for-legal whenever the document is one that should contain it. The reasoning offered is that an unclean assignment on an employment or consulting agreement can come to light years afterward, during litigation, financing or M&A diligence, and is difficult to repair by then. Ownership and assignment are on that basis ranked as the highest-stakes clauses in most agreements. Both the claim and the placement rule come from the ip-legal plugin's ip-clause-review skill.